**Worked example: an approved-channel rollout of Claude Tag**

A software company on Claude Enterprise wants Claude to answer in #support, #docs and #releases, and in no other Slack channel. Leaving the other channels alone won't achieve this, because any member can invite Claude to a public channel. The administrator, Priya, therefore enables Claude in the three channels and then switches it off by default. She uses the Claude Tag API, a beta that only Claude Enterprise organizations can use.

*Approved channels come first.* Switching off the default also reaches channels where people are working with Claude. Priya sets up each of the three channels with `enabled` set to `true` (C# and Go spell it `Enabled`). The #docs channel was set up months ago, and its other settings survive. Immediately after each setup, she attaches every Bundle that the channel needs. A Bundle is a named set of access, and attaching it promptly gives the first session its tools.

*The default comes second.* Four steps run once, in this order:

1. An organization owner turns off Claude Tag read-only mode, if it is on.
2. The owner turns off the default, **Enable Claude Tag in Slack**.
3. The owner turns read-only mode on, so that people can't turn Claude on by hand.
4. Priya audits all channels and workspaces, and clears `enabled` wherever a workspace or an unapproved channel stores `true`.

*Side effects.* Priya tells staff that Claude also goes off in group direct messages. If #releases were shared across a Slack Enterprise Grid, the steps might turn Claude off there too, despite the approval. One-to-one direct messages are outside the procedure. For those and for a Grid's shared channels, she reads "Limit Claude Tag to specific channels" in the Claude Tag documentation.